Needing a 200k-token response narrows the choice of Claude model and API. That length exceeds 128K tokens, the stated max output of Claude Sonnet 5.6, and Sonnet 5.6 is not among the models named for the higher batch limit of 300k tokens. Three other Sonnet models are named (5.5, 5, and 4.6), along with Claude Haiku 5.5 and five Opus models (5.5, 5, 4.8, 4.7, and 4.6). With one of those, the route to longer output is the Message Batches API plus the beta header `output-300k-2026-03-24`.